**Q: I'd heard the schema compilation limit only bites people who juggle lots of JSON schemas. True?**

Not in every setup. On Claude Opus 5.6 and Claude Sonnet 5.6, an organization can use up its share of time for compiling JSON output schemas, and sending fewer different schemas is one remedy. In four situations, though, the limit is more likely to be hit even with a single schema:

- on Amazon Bedrock
- on Vertex AI
- with HIPAA readiness
- with a customer-managed encryption key

If any of these applies, send requests more slowly. The error is a 429 with code `schema_compilation_rate_limit_exceeded` on the Claude API, and a 529 on Bedrock and Vertex AI.